Monitoring for a fishing-charter assistant flags every empty reply as a failure, and it fires each dawn when the service loads its tide and tackle guide into Claude's prompt cache with a `max_tokens: 0` Messages API request.

The empty reply is the expected result of such a pre-warm. It is an ordinary `message` object, shown here in part for `claude-opus-5-6`:

```json
{
  "type": "message",
  "role": "assistant",
  "content": [],
  "model": "claude-opus-5-6",
  "stop_reason": "max_tokens",
  "stop_sequence": null
}
```

The `usage` block is fully populated and reports `output_tokens: 0`. In an example response it also holds a `cache_creation` object that splits writes by TTL (cache lifetime) into `ephemeral_5m_input_tokens` and `ephemeral_1h_input_tokens`, an `iterations` array whose single entry has type `"message"` and repeats the token counts, `service_tier: "standard"`, and `inference_geo: "global"`.

The developer can exempt these calls from the empty-reply alert and log `usage` for them.